**The OIDC token in Claude Code GitHub Actions**

The OpenID Connect (OIDC) token is what a Claude Code GitHub Actions workflow uses to authenticate when it runs through Amazon Bedrock, Google Cloud's Agent Platform, or Microsoft Foundry. GitHub issues the token to the workflow, and a cloud account that has been configured to trust it gives each workflow run short-lived cloud credentials. Because authentication rests on this token, the repository holds no long-lived cloud credential. GitHub requires the `id-token: write` permission in the workflow before it issues the token.